**The three `export` lines and a fresh shell**

The three `export` lines from `cma-server-admin bootstrap` configure a worker for a self-hosted Claude Managed Agents server:

```text
export ANTHROPIC_BASE_URL='http://127.0.0.1:8400'
export ANTHROPIC_ENVIRONMENT_ID='env_...'
export ANTHROPIC_ENVIRONMENT_KEY='sk-ant-oat01-...'
```

For a local experiment, run them in a new shell in which `ANTHROPIC_API_KEY` isn't set, so the server API key stays out of the worker's variables. The agent's commands can still read whatever you can, the keys in the quickstart machine's `.env` included, so prefer a disposable machine.